A data engineer wants his pipeline sessions to follow him onto his tablet, but he never wants to begin new work from there. In the Claude Desktop app's Code tab, Remote Control puts local and SSH sessions on his other signed-in devices, and one dropdown covers both questions. He opens **Settings > Code** or **Settings > Claude Code** and finds **Use Remote Control from your phone and other devices**:

| Choice | New Desktop sessions connect | Folders offered to other devices for new sessions |
| :- | :- | :- |
| **Off** | No | No |
| **Only continue existing sessions** | Yes | No |
| **Only start new sessions** | No | Yes |
| **Continue and start new sessions** | Yes | Yes |

He picks **Only continue existing sessions**. A colleague who also launches tasks from her phone would choose **Continue and start new sessions**.